**Decision guide: which Claude interface fits your situation?**

Find the situation that matches yours and use the Claude interface named beside it.

**You want Claude's Chat interface.** Go to claude.ai, which is the address of Chat.

**Your device runs iOS.** Choose Claude for iOS, one of the two mobile ways to access Claude.

**Your device runs Android.** Choose Claude for Android, the other mobile option. Between them, these two apps cover access to Claude on mobile devices.

**You prefer a desktop app.** Use Claude Desktop. It is an interface in its own right, offered alongside Chat (claude.ai), the iOS and Android apps, and the Claude Console / API.

**You want a link to launch the app.** Both kinds of app support this. Claude Desktop can be opened with a link, and so can the Claude mobile app, so the wish to open Claude from a link does not force a choice between desktop and mobile.

**You plan to use Claude Cowork.** Cowork is available on web, on desktop and on mobile. Someone who is away from a desktop computer can still use Claude Cowork on a mobile device, and someone who would rather work on the web can use it there.